**While rolling back self-hosted Claude Managed Agents, is there a reason not to list our authorization server under `agent_identity.direct.audiences`?**

There is. If you use workload authorization grants (WAG, in beta), keep two values for each authorization server out of the old release's `agent_identity.direct.audiences`: its issuer URL and its token endpoint.

A grant is a short-lived JWT that your server signs to identify an agent and then trades at the authorization server for an OAuth access token. With the issuer URL or token endpoint in that list, an MCP server could offer an agent token to the authorization server as a grant. Check the old release's list for both values, for every authorization server that you use.